`Your usage limit has reset` is the line Claude Code (v2.1.234 or later) shows when its wait for a claude.ai usage limit reset was interrupted by a long computer sleep. It appears if the computer slept for more than about 30 minutes and the limit reset during that sleep. In that case, press `Enter` to continue the task. After a shorter sleep, or a sleep that ended before the reset, Claude Code continues without your input.